A chip-design house runs a datasheet assistant on several platforms. Its developer scripts a checklist of admin actions and wants to mark the ones that leave something permanently on.

The lasting setting is Access Transparency, which records Anthropic personnel access to the data it covers and can't be turned off once on. It starts one workspace at a time. On Claude Platform, Claude Platform on AWS and Claude Models on Google Cloud (Anthropic managed), two actions trigger it: turning on Enterprise Frontier Safeguards (EFS, in beta) for the workspace, or attaching a customer-managed key. On Claude Platform and Claude Models on Google Cloud (Anthropic managed), a third action does as well: turning off Anthropic Human Review, which an Organization Admin can do after the EFS terms are accepted. Companies offering EFS to customers follow different rules in the organization that carries customer traffic.